**Q: Which is worse when migrating on the Claude API: an old thinking setting that errors out, or one that gets accepted?**

The accepted one. A measured migration showed both cases. A legacy thinking configuration written in a dated budget-tokens shape was rejected outright at the field level on every current Claude model, which probes verified, and it had to be re-authored before any model comparison could run at all. That failure is blocking but obvious. The period-correct form of the legacy configuration runs everywhere, and it inflates cost instead of crashing. Nothing forces you to notice the extra spend, so check your thinking parameters against the current API surface even when requests succeed.